**One Write-holder among three workers**

Only one worker out of three is granted the `Write` tool in Anthropic's managed-agent template for building pitch decks. The single holder is `deck-writer`, while its two fellow leaf workers (subordinate agents assigned one part of the task), `researcher` and `modeler`, go without it. This three-worker arrangement with a single Write-holder describes the Pitch Agent managed-agent template in the anthropics/financial-services GitHub repository.